**Which customer account does this sign-in belong to?**

Samir runs a multi-tenant CRM with an MCP server. His draft code takes the first customer account whose trusted issuer matches an incoming token, and a reviewer asks what happens if two accounts match.

Under Enterprise Managed Auth (Claude Team and Enterprise plans), the authorization server must settle on exactly one workspace, meaning one customer tenant, before it validates the identity assertion that Claude presents. The rule has two branches:

- If Samir uses tenant IDs and the assertion carries `aud_tenant`, he takes the workspace that claim names.
- Otherwise he takes the workspace that registered the assertion's `iss`. He rejects the assertion if no workspace registered it or if more than one did.

Picking the first match is therefore wrong. Once the workspace is found, the validation checks follow, starting with an exact match of `iss` against that workspace's trusted issuers.